**There's a Deny on `sts:AssumeRole` with principal `*` in two EFS roles. Doesn't that lock everybody out?**

It applies far more narrowly than that. The statement is `OnlyNamedRolesMayRemove`, found in the trust policies of the transcripts and review roles for a customer-held Amazon S3 bucket in Claude Platform's Enterprise Frontier Safeguards (EFS). It takes effect when the caller requests the removal source identity (the session label used for deletion) and is not a named Anthropic role. The transcripts role's condition reads:

```yaml
Condition:
  ArnNotEquals:
    aws:PrincipalArn: ["arn:aws:iam::804820989669:role/anthropic-storage-broker-transcripts"]
  StringEquals:
    sts:SourceIdentity: anthropic-efs-transcripts-removal
```

Only `anthropic-storage-broker-transcripts` escapes that Deny when asking for `anthropic-efs-transcripts-removal`. On the review role, the guarded identity is `anthropic-efs-review-removal`, and two roles are exempt: `anthropic-review-broker-cases` and `anthropic-review-broker-aws`.